A pull request at a paper mill adds the outbound proxy's address in a single place, and the reviewer asks whether one entry covers everything that links Claude to the maintenance tools. It doesn't. In a Claude Enterprise MCP tunnel installed with Helm, both the setup component and the tunnel client need the forward proxy's address, so `values.yaml` has two `HTTPS_PROXY` entries:

```yaml
setup:
  extraEnv:
    - {name: HTTPS_PROXY, value: "http://proxy.example.corp:3128"}
tunnel:
  client:
    extraEnv:
      - {name: HTTPS_PROXY, value: "http://proxy.example.corp:3128"}
```

Merge these into the keys that the file already has. The `client` block, for example, goes under the existing `tunnel` key.

The address ends up stored in the pod spec and in the Helm history, so it shouldn't contain credentials. If the forward proxy demands them, prefer a rule that lets the stack through without them.